A developer documenting a code-migration service is drawing up a list of the Claude API routes it calls. The service's agent answers questions while long refactoring jobs run, and she wants to mark which routes the feature's data-handling terms cover.

That behavior comes from async tools in Claude Managed Agents, in beta under the `managed-agents-2026-04-01` header. Its data-handling terms apply to three endpoints:

- `/v1/agents`
- `/v1/sessions`
- `/v1/environments`

The terms have two parts. The feature is not eligible for zero data retention (ZDR), except for self-hosted Managed Agents under Legacy ZDR. It is also not eligible for HIPAA, a status shared by all Managed Agents sub-features.

Although async tools are switched on when a session is created, the terms reach beyond `/v1/sessions`, so she marks all three routes in her list.